Looking back over a month of notes on a commit-message writer, a developer finds 0.71 from forty cases, 0.78 from the fifteen hardest, and 0.74 from a run with extra repeats. None of the numbers can be ranked against the others.

Eval hill-climbing, the loop of changing a Claude-powered app and re-running a fixed eval, keeps its history comparable through one rule: every round runs the entire set, every case, at the chosen rep count (the number of times each case is repeated). Each round writes to its own folder, `vN/`, where N is the round number. Per-case rows go in `vN/results.jsonl` and the aggregate goes in `vN/summary.json`. Once the developer adopts this, any two rounds cover the same cases and reps, and their scores can be set directly against each other.